# Troubleshooting: the reasoning panel in a streamed Claude chat looks wrong

This entry covers apps on the Claude API that use thinking, the work Claude does before it answers, and put it on screen during a stream. The reference pattern is Anthropic's "Streaming thinking summaries" example: the summary of Claude's thinking appears as it arrives, and the answer follows.

**The panel stays empty and the answer begins right away.** Check the `display` value. With `"omitted"`, the API sends no thinking text ahead of a streamed answer, so the panel has nothing to render. That setting lets the answer start sooner, but it does not suit an interface built to stream a summary.

**The panel fills on some turns and not on others.** This is expected with adaptive thinking, in which Claude determines for each request whether to think. A single conversation can mix both kinds of turn, so the interface has to handle a reply that has no summary. Frequency also depends on the model and on effort, the setting for how many tokens Claude spends on the whole response. Claude Fable 5.2 thinks before almost every reply at `high` effort and higher.

**The text reads like a digest, not like working notes.** It is a digest. A different model writes the text in a thinking block from Claude's full thinking and keeps the key ideas. No `display` value returns the raw thinking; in the rare case that you need it, contact Anthropic sales at sales@anthropic.com.

**The bill stayed the same after the panel was hidden.** You pay for the full thinking with any `display` value. Dropping the streamed summary can make the answer start faster, but it does not make the response cheaper.